Editing or deleting a particular comment on a Zoom Revenue Accelerator conversation requires a path with both IDs, `/zra/conversations/{conversationId}/comments/{commentId}`. PATCH on it edits the comment (`editConversationCommentById`) and DELETE removes it (`deleteConversationCommentById`). Reading or adding comments uses the shorter `/zra/conversations/{conversationId}/comments`. According to the partner-built Zoom plugin for Claude, POST there is `addConversationComments` and GET is `getConversationCommentsById`.